The retrieval-augmented generation (RAG) example in the Claude Academy course "Building with the Claude API" runs the query "What did the software engineering dept do last year?" against report.md, a fictional report. The vector search returned two chunks. "Section 2: Software Engineering" was the closest match at a distance of 0.71, and the Methodology section was second closest at 0.72. Lower cosine distances indicate higher similarity.